**Q: Does Notion use one big Claude agent for a whole workflow, or split it up? And how does access work?**

A: Notion splits it up. Using Claude Managed Agents, it created a Claude agent for each stage of work: one that investigates, one that plans and one that builds. Product manager Eric Liu, asked by Anthropic how Notion makes sure these agents act safely, said the useful part of this design is that each agent can have its own permissions, its own contexts and its own automations. As an example, he said the review agent is managed by a few people, while many people can manage the investigator agent.